A setup request (Set Up Slack Channel) behaves differently in the Claude Tag API when its target channel has been set up before. There it acts as an update, and any errors that come back are an update's errors. If the API refuses the request, the channel holds on to what it had stored. One exception applies, and it concerns the reply mode after a `409` response. The API is in beta and available only to Claude Enterprise organizations.